**What Claude receives when you talk into your phone**

Priya runs a small catering business and has been recording voice memos, transcribing them by hand, then pasting the text into Claude on her phone to plan menus. She assumes Claude needs written input and wonders whether speaking directly would give Claude something different to work from.

Dictation on the Claude mobile apps removes her transcription step. When she dictates, her spoken words are converted to text, and that text is used to prompt Claude as if she had typed it out. Claude therefore works from a written prompt either way. If she says, "Suggest a three-course menu for forty guests using autumn vegetables," those words become the text prompt, the same as if she had keyed them in. Her manual copying adds nothing that dictation doesn't already do.